Client-side fallback, the beta Claude SDK middleware that resends a refused request to the next model in a list, doesn't retry every refusal when the response is streamed. Some refusals in a stream aren't passed to a fallback model. Streaming code therefore still has to check the stop reason, even when the middleware is set on the client.